**Q: Heard the phrase "context awareness" in a talk about Claude agents. What does it mean, and does Claude Opus 4.5 have it?**

Context awareness means that a model tracks its remaining context window throughout a conversation. It can then manage a long-running task against the space that's left instead of guessing how many tokens remain.

Claude Opus 4.5 doesn't have it. Only two models do: Claude Sonnet 4.5 and Claude Haiku 4.5. For those, the Claude API supplies the tracking information automatically, and the budget is 200k tokens on both. Bear in mind that Claude Sonnet 4.5 is retired on Anthropic-operated platforms. To give a model an explicit budget, use task budgets (in beta) on a model that supports them.